**Query plans in the S&P Global tear-sheet skill**

A query plan, in the S&P Global tear-sheet skill (anthropics/financial-services), is the list of data retrieval steps included in each audience's reference file, such as `references/equity-research.md`. Each plan has 4-6 steps. The skill calls these steps "starting points, not rigid constraints" and tells Claude to prioritize data completeness over minimizing the number of calls to the S&P Global tools.